**The native Claude Code binary**

The native Claude Code binary became what the CLI launches in version 2.1.113, released April 17, 2026. That release changed the CLI to spawn the binary instead of running bundled JavaScript. The binary was delivered through a per-platform optional dependency, meaning a separate optional dependency for each platform.